**`execution_time_exceeded`: when it is returned**

`execution_time_exceeded` is an error code that both sub-tools of the Claude API code execution tool, bash and the text editor, can return. It appears when a tool call runs past the maximum execution time. Programmatic tool calling, available with `code_execution_20260120` or later, brings a further constraint: every REPL cell is limited to 90 seconds of wall-clock time. Claude Haiku 4.5 doesn't offer programmatic tool calling.